**Q: I'm not very technical, sorry! How do I personally hook Claude up to our Raiser's Edge NXT account, and how will I know it worked?**

You'll use the Blackbaud connector, and as an individual user the steps are short:

1. Log in to Claude with your enterprise account.
2. Open the connectors directory.
3. Search for Blackbaud, open its page, and connect it to Claude.
4. Sign in with your Blackbaud ID and grant the permissions.

You'll know that setup is complete when the Blackbaud connector shows as "Connected". Two different logins are involved: your enterprise account for Claude and your Blackbaud ID for the Blackbaud sign-in.